Marek maintains a payments library and starts every Monday the same way: he opens Claude Code, pastes a long set of instructions from a notes file, points it at two repositories, and waits. He wants to store that setup once and have it run without him.

Claude Code has a feature for this called a cloud scheduled task. It is a saved Claude Code configuration made of three parts: a prompt, one or more repositories, and a set of connectors. Marek packages those once, and the task then runs automatically. Cloud scheduled tasks were formerly called routines, and the earlier name still appears, for example in the address claude.ai/code/routines, where he creates one. The feature is in research preview, so its behavior, limits, and API surface may change.